# Deletion protection in the Anthropic Terraform provider

`deletion_protection` is a resource argument that makes the Anthropic Terraform provider refuse to destroy or replace a resource. It appears on types such as `anthropic_workspace`, `anthropic_service_account`, `anthropic_federation_rule` and `anthropic_skill`, and each type's Terraform Registry page shows it. The default is `true`. A resource that you import gets that default too, and so does one that an earlier build of the provider created.

## Failures at plan time

In three situations the plan itself fails: `terraform destroy` would remove a protected resource, the resource's block has been deleted from the configuration, or a configuration change requires replacing the resource. When a destroy or a deleted block is stopped this way, nothing is destroyed.

## Failures at apply time

A replacement that Terraform forces behaves differently. Terraform does not inform the provider when the replacement comes from `-replace`, from `replace_triggered_by`, or from a tainted resource. The plan can therefore finish without errors, and the refusal arrives only during the apply. By then the apply may already have destroyed resources that depend on the protected one, which is the reason to switch protection off before forcing a replacement.

## Where the setting is read

The provider takes the value from state, Terraform's record of the resources it manages. Two consequences follow. First, a single apply cannot both disable protection and destroy the resource, so the change of setting needs an earlier apply of its own. Second, protection outlasts the resource block. This separates it from Terraform's own guard:

```hcl
lifecycle { prevent_destroy = true }
```

Unlike that `lifecycle` setting, `deletion_protection` continues to hold once the block has been deleted from the configuration.